# Frame rate and Resolution in the View menu

**Frame rate** and **Resolution** are settings that tune the video stream from the simulator in Claude Code Desktop's iOS Simulator pane, which is in public beta on macOS. Use them if the pane's **View** menu lists them. Lower either one when the pane strains your Mac. Both settings change how the pane displays the device and have no effect on how the app runs.